`churn-reduction` is one of the skills in the Kowalah plugin, listed in the Claude marketplace for marketing team leaders. Its opening question is "Which customers are at risk, and what do we do?" The skill helps run, improve or set up how a team keeps and grows customers alongside customer success, including spotting those at risk of leaving and acting in time.